The Powered by Claude directory is Anthropic's list of businesses that use Claude in building product experiences for their own customers. Anthropic describes those experiences as "better, faster, and safer." The directory is presented on claude.com/partners alongside a different listing, the services and reseller partner directory, which covers firms that help businesses buy, deploy and build with Claude.